An astronomy app answers sky-watching questions for users on several continents. Its developer built a loop that tries one Google Cloud location, then the next, hoping to land wherever there is room. The team has no preference about where requests are processed.

The global endpoint of Claude Models on Google Cloud (Google managed) does that routing itself: it sends each request to any region with available capacity. It is the recommended endpoint type and suits maximum availability when data residency (where requests are handled) is flexible. The region value is `"global"`, and cURL requests use the host `aiplatform.googleapis.com`.

In Python, one client replaces the list of locations:

```python
from anthropic import AnthropicVertex

client = AnthropicVertex(project_id="MY_PROJECT_ID", region="global")

message = client.messages.create(
    model="claude-sonnet-5-6",
    max_tokens=1024,
    messages=[{"role": "user", "content": "Why do meteor showers recur?"}],
)
```

On Claude 4.5 and later models, the other two endpoint types cost 10 percent more.